# Runbook: Recurring Claude Model Lifecycle Check

Run this procedure on a regular schedule for every application that calls a Claude model. A deprecated model still works but is no longer recommended; a retired model is unavailable.

1. **Export API usage.** In Claude Console, go to the Usage page (platform.claude.com/spending/api-usage) and click **Export**. The CSV lists usage by API key and model, which points to the places still calling deprecated models.

2. **Label each workload with its platform.** The Anthropic-operated group is the Claude API, Claude Platform on AWS, Claude Models on Google Cloud (Anthropic managed), and Microsoft Foundry. The partner-operated group is Amazon Bedrock (`bedrock-mantle` and `bedrock-runtime`) and Claude Models on Google Cloud (Google managed). Google Cloud appears in both groups, so record who manages the offering.

3. **Look up dates for Anthropic-operated workloads.** Use Anthropic's model deprecations page, and watch for a date tagged with a platform's name, which is how exceptions are shown. Claude Opus 4.5 retires January 22, 2027, but on Microsoft Foundry it retires February 22, 2027 for Azure subscriptions that sent it requests before January 22, 2027.

4. **Look up dates for partner-operated workloads separately.** Partners set their own retirement schedules, so a model's status and dates can differ there. Consult the model table for that platform.

5. **Schedule migrations.** For each deprecated model, pick the recommended replacement or another active model, test the application thoroughly well before retirement, and update the code as soon as possible. Anthropic's support team can help with migration questions.

6. **Scan error logs.** Requests to a retired model fail, and on the Claude API the Messages API responds with a 404 `not_found_error`. When one appears, check whether the requested model has been retired.